A Windows computer needs Windows 10 or 11, hardware virtualization turned on, the Virtual Machine Platform feature turned on, and the .msix build of Claude Desktop before an endpoint detection and response (EDR) sensor can run in its Claude Cowork virtual machine. Macs and Windows machines share the same version floor: Claude Desktop 4.4212.0 or later. These are the app and system requirements of the Cowork EDR sensor integration, available in beta to Team and Enterprise plans.